Before a budget meeting, a finance manager at a hospital group wanted to put plain questions to his company's staffing data. The data sits in Visier, and he had heard that it could be reached through Claude. The Visier listing in the Claude marketplace describes exactly this use: "Ask Vee questions about your people and work data in Visier." Vee is what the questions are addressed to, and the data being asked about is the organization's own people and work data held in Visier. One condition decides whether he can go ahead, because the listing states that it "Requires a Vee subscription." His first step is therefore to confirm that a Vee subscription is in place, and then to add the Visier integration to Claude from its marketplace page.